Tool-splitting, the practice of dividing one long-running Model Context Protocol (MCP) operation into start, status and result tools, cannot be orchestrated by the host application, according to SEP-1686 (created 2025-10-20). The split rests on conventions and may be implemented differently from one server to the next. One server may expose three tools for a single conceptual operation, while a server with more complex, multi-step operations may expose more.